**Why today can be missing from a daily Claude for Government report**

If a daily request ends at the current moment, say `2026-11-06T15:30:00Z`, the end is rounded down to `2026-11-06T00:00:00Z` and November 6 falls outside the range. The fix is an `ending_at` of the next date at `00:00:00Z`. The start is rounded down in the same way, and requests without daily rows are rounded to the hour. Sending a different offset doesn't shift the day boundaries, which stay at midnight UTC. This rounding applies to the Analytics API (beta) of Claude for Government.